Hardware virtualization (KVM) is what Claude Cowork relies on when Claude runs commands on a Linux computer through Claude Desktop (beta on Linux). Most computers support it, though it is sometimes switched off in firmware. If Cowork reports that virtualization isn't available, enable it in your BIOS or UEFI settings and then restart the machine. With unified Claude, tasks run in the cloud, so KVM matters only for local commands.